**If the bearer token for one of my Claude Code scheduled tasks leaks, can someone just POST commands and have the task obey them?**

Whoever has the token can call the task's `/fire` endpoint and include `text`, the optional per-run context field. What they send does not reach the cloud scheduled task (a research preview feature, formerly routines) as direct instructions, though. It is wrapped in a `<routine-fire-payload>` block that labels it untrusted data and tells Claude not to follow instructions inside unless the task's own prompt says to.

The wrapper labels the text; it doesn't stop the token from starting runs. To cut off a leaked token, open the **Edit scheduled task** dialog and click **Regenerate**, which invalidates the previous token, or **Delete token**, which removes the API trigger. Both take effect immediately.